**Prompts work through the gateway, but `/fast` blames the network**

Ordinary Claude Code prompts can succeed through a company LLM gateway while `/fast` answers `Fast mode unavailable due to network connectivity issues`. The two kinds of traffic take different routes. Inference goes to the gateway address set in `ANTHROPIC_BASE_URL`, but the request that determines whether fast mode is available ignores that variable and heads straight for Anthropic's own host. If the network forbids direct outbound connections, that request cannot complete. Ask for the host, `api.anthropic.com`, to be added to the allowlist; the alternative is setting a skip variable for the fast mode availability check.